**Best practices for listener handler logic**

A listener handler in the Claude Agent SDK email-agent demo (TypeScript) is the async function that runs when the listener's event fires. The demo recommends four habits for its logic: filter early with early returns to avoid unnecessary work, use precise filters to avoid false positives, keep the logic fast (under 1 second), and test it thoroughly, especially the filtering. An early return looks like this:

```typescript
if (!email.from.includes("example@email.com")) return;
```